**launch-your-agent: the default agent and environment**

launch-your-agent, a Claude Code skill in the GitHub repository anthropics/launch-your-agent, begins every Claude Managed Agents build from the same starting point. That point has one agent, which runs the newest Opus-class model with the full `agent_toolset_20260401` toolset and the `always_allow` permission policy. Alongside it sits one cloud environment with `unrestricted` networking and no extra packages. The skill's founder interview then works out what the first version needs beyond these defaults.